**Worked example: two gateway failures in a row**

An operator runs self-hosted Claude Managed Agents with the `gateway` provider and the `bedrock-invoke` format. Model calls pass through the team's model gateway and a proxy. The `streaming` setting and the server's limits are at their defaults.

*First failure.* Every turn fails. The operator begins with the gateway's address and credential and finds that both are correct. The gateway's log comes next, and it shows the gateway refusing part of each request. The fix for that log entry is to make the gateway meet the model gateway requirements, so the operator changes the gateway accordingly. Turns begin to succeed.

*Second failure.* Later, short replies still work, but long ones fail. The fix depends on whether replies stream, so the operator settles that first. The `gateway` provider's `streaming` setting is off by default for `bedrock-invoke`, as it is for `vertex-raw-predict`. Nobody has changed the setting, so these replies don't stream.

That answer selects the fix. Turning off gateway buffering is the remedy for streamed replies, so it doesn't apply here. For replies that don't stream, the read timeouts of the model gateway and its proxies need to match `limits.model_call_timeout`. The limit is at its default of 20 minutes, and both the gateway and the proxy have shorter read timeouts. The operator raises each of them to 20 minutes.